**HTTP 400 as the usual symptom of a retired model**

HTTP 400 is the response to most uses of a retired model in Claude Managed Agents (beta). The API returns it in three situations. The first is creating a session with an agent version whose model, or whose advisor model (a second model the agent consults), is retired. The second is creating a session with an agent that lists another agent that uses a retired model. The third is a request that sets a retired model on an agent or in a session override.